A ticket at a hotel-concierge chatbot company contains two questions squeezed into one line: "What does our model name actually refer to, and when does it go away?" The developer assigned to it reads a page about naming, finds it answers only the first half, and marks the ticket blocked.

The two halves belong to two Claude Platform pages. "Model IDs and versioning" (https://platform.claude.com/docs/en/about-claude/models/model-ids-and-versions) explains how model IDs, aliases, and pinned snapshots work. "Model deprecations" (https://platform.claude.com/docs/en/about-claude/model-deprecations) gives lifecycle status and retirement commitments for every Claude model.

She splits the ticket accordingly. The chatbot calls `claude-sonnet-5`, the Claude API ID for Claude Sonnet 5, so the naming question goes to the first page. The lifetime question goes to the second: Claude Sonnet 5 is Active (legacy), retiring not sooner than June 30, 2027.